**Q: I'm new to this and a bit nervous. If I use the inventory-planner skill, nothing goes to my suppliers until I say so, correct?**

Correct. The inventory-planner skill in Anthropic's small-business plugin tells Claude to wait for an explicit yes before sending a purchase order (PO) or a vendor email. The skill's reasons are that purchase orders commit money, and vendor emails go out under your name and spend goodwill. Before asking for your approval, Claude is instructed to state the vendor, the line items and the total, so you see who is being ordered from, what is being bought and what it costs.